Before rolling out a new tool to her department, a legal operations manager wants to tell colleagues what happens between asking for a review of an AI system and receiving the document.

In the ai-governance-legal plugin of Anthropic's anthropics/claude-for-legal repository, the `aia-generation` skill runs an AI impact assessment in seven steps:

1. Read the practice profile and confirm that the impact assessment house style is populated.
2. Choose the fast or full risk track from the governance tier and use case characteristics.
3. Run intake as a conversation, not a form.
4. Classify the system under each regime in the regulatory footprint, researching tier, prohibited-practice exposure and applicable obligations, and citing primary sources.
5. Write the assessment in house style.
6. Diff it against the AI policy commitments in the profile.
7. Output the assessment, a conditions list and handoff flags.